**Capabilities and Tools of the Wealth.com Plugin, Side by Side**

The Claude marketplace on claude.com lists Wealth.com under plugins. It is meant for financial advisors and their teams, and it supplies Claude with estate-planning intelligence by giving it access to clients' estate plans, tax returns and documents. The listing describes the plugin in two ways: as six key capabilities written for advisors, and as nine named tools.

The listing gives the tool names without descriptions. The table below pairs each capability with the tools whose names resemble it, so the pairing rests on the names alone.

| Key capability | Tools with similar names |
|---|---|
| Client lookup | `find_client`, `get_clients` |
| Estate snapshots | `get_estate_snapshot` |
| Risk analysis | `get_estate_risks` |
| Executive summaries | `get_executive_summary` |
| Annual Tax Lookback reports | `get_lookback_report` |
| Document intelligence | `list_documents`, `upload_extract_document`, `get_extraction_result` |

Read this way, four capabilities have one similarly named tool each, client lookup has two, and document intelligence has three, which accounts for all nine. The listing spells out the document types that document intelligence covers: wills, trusts, tax returns and statements.

The names follow a visible pattern. Six of the nine begin with `get_`: `get_clients`, `get_estate_risks`, `get_estate_snapshot`, `get_executive_summary`, `get_extraction_result` and `get_lookback_report`. The remaining three open with different verbs, namely `find_client`, `list_documents` and `upload_extract_document`.